**Worked example: tidying a draft built on FDA-Clinical-Protocol-Template.md**

Suppose a protocol writer has drafted a study protocol from the clinical trial protocol template that ships with the clinical-trial-protocol skill in Anthropic's anthropics/healthcare repository. Four problems remain in the draft, and the template's own instructions settle each one.

First, the writer dropped one of the template's sections because it had no bearing on this trial. The template asks for every section to be incorporated, in the same order. The writer restores it to its original place and indicates that it is not applicable.

Second, the draft mixes two kinds of leftover text. The template contains instruction/explanatory text, set in italics, and example text, set in [regular font]. Inside example text, <angle brackets> flag the places where specific information has to be inserted, so the writer searches for any brackets that are still unfilled.

Third, an italic line still sits under a heading: "*No text is to be entered in this section; rather it should be included under the relevant subheadings below.*" Italic text of this kind explains what content belongs in a section and notes when one should be left blank. The writer leaves that heading blank, places the content under its subheadings, and deletes the italic line. Footnotes to instructional text are deleted too.

Fourth, the draft still opens with the Preface and the Resources list. Both are to be removed before the protocol is finalized and distributed. The section headers include formatting to generate a table of contents, which the writer can use for the finished document.